"Building agents with Agent Skills: Equipping agents for specialized work" is an article that Anthropic published on January 22, 2026. It explained why the company stopped building specialized agents and started building skills instead. The article defines Agent Skills as organized folders of instructions, scripts, and resources, each built around a file named SKILL.md. An agent discovers these folders and loads them on demand when it needs to do specialized work.